In a HIPAA-enabled organization, any Claude Messages API request carrying the beta header `thinking-display-titles-2026-12-01` fails with a 400 error. The header enables thinking titles, a beta feature requested on `/v1/messages` through `display: "titles"` that streams short lines about what Claude is working on. The failure occurs because titles have no HIPAA eligibility. Avoiding it means removing that header and using a different value for `thinking.display`.